Gateway values written to `.env` can be overridden on a Docker Compose install of self-hosted Claude Managed Agents, because a shell variable of the same name takes precedence. This affects a server on the default `anthropic` provider that gets its model gateway's address and credential from environment variables. Set those variables in `.env`, not in your shell, and run every Compose command without the shell's copies by using `env -u`:

```bash
env -u ANTHROPIC_BASE_URL -u ANTHROPIC_API_KEY -u ANTHROPIC_AUTH_TOKEN docker compose up -d
```